Low confidence is the label that the Brand Voice plugin's scoring methodology gives a generated brand guideline section that is a best-effort recommendation, and team review is strongly recommended for it. The label requires at least 2 of five criteria: a single source only, content primarily inferred from indirect evidence, significant interpretation required, unresolved conflicts between sources, and limited specificity. As an example, the methodology describes competitive positioning derived from a single sales call where a competitor was discussed, with no supporting documentation. Brand Voice is a Claude Cowork plugin from Tribe AI.